**Warning members about an interrupting restart**

When restarting runners will interrupt cloud sessions in a Claude Code self-hosted environment (public beta; Team and Enterprise plans), members can be told in advance inside their sessions in that environment at claude.ai/code. The notice is a status message, and an Owner is the one to post it. So that it doesn't linger, have the Owner attach an expiry when posting or take it down after the runners return. The place to post is the **Cloud environments** admin page: claude.ai/admin-settings/cloud-environments.